Tomasz, a backend developer, works in Code sessions of Claude Desktop on third-party (3P) on a restricted network. Sessions run fine, yet every attempt to fetch a web page fails. His network blocks `api.anthropic.com`.

The cause is a check inside Web Fetch, the tool that retrieves pages in Code sessions. Web Fetch checks each domain against Anthropic's blocklist, and it fails if it can't reach `api.anthropic.com`. To let it fetch pages anyway, his administrator sets `skipWebFetchPreflight` to `true`. The administrator should understand the effect before changing it: with that setting, Web Fetch fetches pages without checking domains against Anthropic's blocklist at all.